After a small mid-conversation change to its tool list, the agent behind a board game rules helper began searching the internet again, though web access had been switched off. The update had sent a bare `{"type": "agent_toolset_20260401"}` entry.

In Claude Managed Agents, the `tools` and `mcp_servers` arrays given to `sessions.update()` are full replacements. An update has to keep the toolset's `default_config` and `configs`, plus each custom tool's `permission_policy`. Otherwise the policy reverts to `always_allow` and the web tools come back on. This Python SDK call, made while the session is `idle`, restates the toolset's settings:

```python
client.beta.sessions.update(
    session.id,
    agent={
        "tools": [
            {
                "type": "agent_toolset_20260401",
                "default_config": {"permission_policy": {"type": "auto"}},
                "configs": [
                    {"name": "web_fetch", "enabled": False},
                    {"name": "web_search", "enabled": False},
                ],
            },
        ],
    },
)
```

Any custom tools or MCP toolsets the session should retain go in the same array.